Pro and Team Standard plans had their default model in Claude Code changed from Sonnet to Opus in version 2.1.280. Before that release, these two plans defaulted to Sonnet in Anthropic's agentic coding tool. The change brought them into line with the Max, Team Premium and Enterprise plans, which already had Opus as their default.